At a local meetup, the developer of a knitting-pattern app demonstrates how she stores each pattern PDF with Anthropic once and then asks Claude about it many times. Her closing slide is a "limits and caveats" list for an audience of strangers who build all sorts of products, and she is unsure what to write beside the word HIPAA.

The technique in her demo is the Files API, served at `/v1/files`: an upload returns a `file_id`, and Messages API requests refer to that ID in a `document`, `image` or `container_upload` block. Its HIPAA status is "Not eligible". Anyone whose project requires HIPAA coverage should know that the Files API does not qualify for it.

The slide can add the neighboring fact. The Files API is not eligible for zero data retention either, and files remain until explicit deletion or their configured expiration.